# Troubleshooting a Campaign Gift Pyramid in the Claude App

These entries cover the interactive gift pyramid, a fundraising goal divided into tiers from the lead gift down, that Claude draws inline in the Claude app.

**The pyramid has tiers but says nothing about my pipeline.**
The prompt was probably too plain. "Show me a gift pyramid" tends to yield the tiers alone, which is the spreadsheet a development director already knows how to build. Ask again for the "qualified prospects I'd realistically need" at each tier, and the 3-to-1 prospect math appears beside the gift counts.

**The prospect counts look too high or too low for us.**
Claude's prospect-to-gift ratios are rules of thumb for the sector, and your real close rate might beat them or trail them. If a previous campaign showed that your top-tier conversion runs closer to 2-to-1, say so, and the prospect counts tighten accordingly. Treat the pyramid as a stress test in any case. It does not decide whether you should launch.

**The shape ignores a known limit on our largest gift.**
State the limit and request a redraw:

```text
Redraw this assuming our lead gift tops out at $250K. What does that do to
the rest of the pyramid, and where does the pressure move?
```

Expect changes well beyond the top row. Most of the weight rests on the top of the pyramid, so a cap on the lead gift alters everything under it.

**I can't work out how to get the visual onto a slide.**
Hover over the pyramid. Options appear for copying it as an image, which can go into a board or campaign committee deck.